When a student leaves an online tutoring service, the backend retires all of that student's stored logins in one call. The developer expected one notification and received four: one for the whole set and three for the individual logins.

That count is correct for Claude Managed Agents (beta), where a vault holds one end user's credentials and this vault held three. Archiving a vault emits `vault.archived` plus a `vault_credential.archived` webhook event for each underlying credential. Deleting a vault works the same way, with `vault.deleted` plus a `vault_credential.deleted` event per credential.

The credential-level events therefore have two causes. They fire when a credential is archived or deleted directly, and also as a result of the vault-level operation. A handler that cleans up per login can rely on the `vault_credential` events for both paths, and it should not assume someone removed that login individually.